Every scheduled run of a ski resort's snow-report writer depends on deployments of one Claude agent. A developer drafts a single Terraform change that deletes that agent, adds a better one, and points all deployments at the newcomer. Nothing in the plan mentions losing a deployment.

Applying it would still lose them. With the Anthropic Terraform provider, destroying or replacing an agent permanently archives all of that agent's deployments, and the plan doesn't show this side effect. Repointing them in the same apply is no protection, because Terraform by default destroys the old agent first.

The safe route splits the work. One apply adds the new agent, updates each deployment's `agent` argument (plus `version`, where set), and turns off deletion protection on the old agent. A later apply, after that one succeeds, removes the old agent's block.